Felix wrote an import job that loads his organization's Claude environment history into a warehouse table. It handled recent records without trouble, then broke with missing-field errors as soon as he backfilled further into the past.

The cause lies in how the Compliance API feed (`GET /v1/compliance/activities`) describes Anthropic-hosted environments. In the `anthropic_cloud` config, four fields may be absent on activities recorded before those fields were introduced: `init_script_sha256`, `init_script_size_bytes`, `num_environment_variables` and `num_packages`.

Felix makes these columns nullable and reads them defensively in Python:

```python
FIELDS = ["init_script_sha256", "init_script_size_bytes",
          "num_environment_variables", "num_packages"]
row = {name: config.get(name) for name in FIELDS}
```

He leaves missing values empty and does not fill in zero. An `init_script_size_bytes` of 0 has its own meaning, namely that no init script is set, so substituting it would misdescribe the older environments.